**Q: Do I have to pick between summarizing the conversation, dropping old tool output, and saving notes? I assumed they were mutually exclusive.**

They can all run in one agent session. The Claude Cookbook context engineering guide, published March 20, 2026, ran a research agent on the Claude API with three features active: tool-result clearing (drops old, re-fetchable tool results), compaction (replaces the conversation with a summary) and the memory tool (notes in external storage). The request passed two beta flags and listed the clearing edit and the compaction edit in the same `"edits"` array of `context_management`. In Python:

```python
betas = ["context-management-2025-06-27", "compact-2026-01-12"]
context_management = {
    "edits": [
        {
            "type": "clear_tool_uses_20250919",
            "trigger": {"type": "input_tokens", "value": 200_000},
            "exclude_tools": ["memory"],
        },
        {
            "type": "compact_20260112",
            "trigger": {"type": "input_tokens", "value": 180_000},
        },
    ],
}
```

This is an abridged version of the demo config, whose thresholds were tuned for demonstration, not production.